A colleague's free and busy times can end up in an organization's custom OpenTelemetry collector after a user asks Claude for Outlook to find a meeting time. Where the colleague's calendar sharing exposes meeting titles to that user, the titles can follow. The same holds for emails, attachments, and calendar entries Claude reads with a tool, including sender, recipient, and attendee names and addresses. All of this travels in the tool outputs that the Claude for M365 add-in records.